**Anthropic support and a failed listing test**

Anthropic support is the contact for switching off the **Continue with Claude** dialog box, which Claude shows to people adding your connector under the beta feature sign-up from your connector. Reach out when your test from the live listing doesn't work, and ask for the box to be turned off for as long as you're fixing the cause. The change isn't immediate: turning the box off takes about 2 hours.